Inside the Excel container on a colleague's Mac, a developer has found the origin folder that the Claude Office add-in uses. She now wants to know which folder under `IndexedDB` holds the conversations.

On macOS, the add-in's chat history sits within the origin's folder at `IndexedDB/<uppercase SHA-256 of "claude-chat-history">`. The folder name is the SHA-256 hash of the string `claude-chat-history`, written in uppercase. She can check that hash in a terminal:

```bash
printf 'claude-chat-history' | shasum -a 256
```

The folder whose name is the uppercase form of that hash is the chat history. For Excel, the origin folders are under `~/Library/Containers/com.microsoft.Excel/Data/Library/WebKit/WebsiteData/Default`. The export guide in the claude-for-msft-365-install plugin documents this naming.